**`order_by=time` seems to do nothing on Claude's analytics cost endpoint. My rows still come back biggest spender first. What am I missing?**

You need `time_bucket_width`. On `GET /v1/organizations/analytics/cost`, `order_by=time` takes effect only when rows are split into time buckets; without a bucket width, `time` behaves the same as `amount`. Once it's set, rows are ordered by bucket in the `order` direction, newest first by default, and inside each bucket by `amount`, highest first. Bucketing also makes `ending_at` required.

```
GET /v1/organizations/analytics/cost?starting_at=2026-09-01T00:00:00Z&ending_at=2026-09-08T00:00:00Z&time_bucket_width=1d&order_by=time&order=asc
anthropic-beta: analytics-usage-cost-2026-08-24
```

This Claude API endpoint is in beta, takes a `read:analytics` or Admin API key, and is closed to organizations with HIPAA readiness enabled.